**Keeping existing MCP tools working**

Existing Model Context Protocol (MCP) tools that wait mid-call for a client's answer do not have to lose SDK support. For backwards compatibility, an SDK is allowed (a MAY-level rule) to go on offering that style, and it is expected (a SHOULD-level rule) to label it legacy or deprecated. Both rules come from SEP-2322, Multi Round-Trip Requests, created on 2026-02-03, and they concern in-line elicitation written with `await`, as in the Python line `await elicit_more_info()`.